Enterprise Frontier Safeguards (EFS, in beta) used through a software vendor places certain duties on the customer. The customer holds its own bucket and key, and the vendor helps with setting them up. The customer's team is also the one that reviews each Safety Case. Enterprise Data Controls doesn't cover the Claude requests that the customer sends through a vendor.